The privacy mod is a Claude Code mod, meaning a plugin whose behaviour lives in a hooks module. Its code is in `mods/privacy` of the anthropics/claude-code repository. Its job is to keep two email addresses from going out as a client's identity: the signed-in account's address and git's address. The model can see both, because the context hands it the account's address to identify the user and tool output shows it git's. The mod also says who reads the account's address through `$.session.identity()`.